Two shift supervisors at a bottling plant take turns at one office PC. Each signs in to Office under their own name and uses Claude in Excel for production tallies. The night supervisor asks whether her chat list will fill up with the day supervisor's work.

Usually it will not. Claude for M365 ties each conversation to a user identity, so a different person who signs in to Office on the device sees their own conversations and not the previous user's. There is one exception. In third-party platform deployments without Claude accounts, the identity comes from the Microsoft Entra ID sign-in in Office. Where Office doesn't supply that sign-in, both people can resolve to the same identity, and they then share a single list. If the supervisors find each other's chats mixed together, that missing Entra ID sign-in is the thing to check.